Whether the part of the plugin that proposes follow-up prompts gets told about a session's skills and slash commands is governed by a single setting, and it is on unless changed, with a default of `true`. The setting is `suggestSkills`. It belongs to next-steps, the community plugin that shows up to three suggested prompts after each turn, and it is listed beside that plugin's other option, `minAnswerChars`.